**Listing and removing kept write grants on Windows**

A directory on a drive that has been removed can leave behind a record of a write grant that Anthropic Sandbox Runtime (srt) kept between sessions in its alpha Windows support. This command discards the record of such an unlocatable root and reports it:

```
srt-win acl forget --all --force
```

For roots still in place, the grants can be viewed with `srt-win user status`. Uninstalling with `windows-uninstall` clears them, and so do `srt-win acl forget <root>` for a single root and `srt-win acl forget --all` for every root.